The macOS Video SDK skill in the partner-built Zoom plugin for Claude (anthropics/knowledge-work-plugins) lays out a primary implementation path of five steps:

1. The backend issues a short-lived Video SDK token.
2. The macOS app initializes the SDK and the event/delegate bridge.
3. The app joins the session and activates media controls.
4. The app maps participant/media events to desktop windows/views.
5. The app handles leave, shutdown and resource cleanup safely.

The first step belongs to the backend, and the remaining four take place in the macOS app.